Ten minutes is the window for completing the bank sign-in step when linking an account to Claude, and going straight back to Claude afterward is part of the process. If transactions aren't there at once, syncing may need a few minutes. This step belongs to Personal Finance (a US-only beta for Pro, Max, and Ultra) and runs in Plaid, which connects apps to banks. Android users see Plaid in a browser tab, iOS users stay in the app, Claude Desktop opens the default browser, and the web version opens a new window.